**Which headers a small HTTP wrapper should allow**

Mei is writing a thin in-house HTTP client for her game studio's tooling. One function removes a stored secret from an agent's store, and she has to decide which extra headers the function should let callers pass through.

The call she is wrapping is the Claude API's beta Delete a Credential endpoint, `DELETE /v1/vaults/{vault_id}/credentials/{credential_id}`, which deletes a credential from a vault. It accepts three headers, each marked optional:

| Header | Type |
|---|---|
| `anthropic-version` | string |
| `anthropic-beta` | array of AnthropicBeta values |
| `anthropic-workspace-id` | string |

Mei gives her function three optional arguments to match. She types the version and the workspace ID as plain strings and types the beta argument as a list, since `anthropic-beta` is defined as an array.